**Three details for a classification question**

What customers can enter, what they see, and how the limit is enforced: these are the three things to describe to your Anthropic account team when you can't tell whether your product reliably limits Claude's instructions or output. Raise the question ahead of go-live. In the period before a reply arrives, handle the offering on Claude Platform as promptable, the class for open-ended instructions and output.